A developer prototyping a homework-help tool brought up self-hosted Claude Managed Agents with the quickstart, using its mock sign-in provider. Now she wants to try alert emails and can't tell which YAML file should hold the mail server details.

With the quickstart's mock sign-in provider, the settings file is `compose.config.oidc.yaml`. The email settings for risk detection, the feature that reports new high-risk sessions and paused agents, go in that file:

```yaml
mail:
  host: smtp.example.com
  from: cma-server@example.com
  recipients:
    - alerts@example.com
  username: mailer
console:
  url: https://cma.example.com
```

If `compose.config.oidc.yaml` already has a `console` section, she adds `url` to it, since the server doesn't start with two. After saving, she sets the SMTP password as `CMA_MAIL__PASSWORD` in the server's environment and restarts the server.